Claude Mythos Preview supports the web search tool, which brings real-time web content and cited sources into responses, on three platforms. They are the Claude API, Claude Models on Google Cloud (Google managed), and Microsoft Foundry. This list is specific to Claude Mythos Preview and is shorter than the set of platforms on which the web search tool is available in general.